**Q: Will a Claude project commit straight to my main branch? And I've been assuming it never opens a PR unless I ask.**

By default, a cloud thread that changes code works on a new branch, started from the repository's default branch. A cloud thread is a project task running as a cloud session.

Your assumption about pull requests needs adjusting. The thread opens one when you ask, but it can also open one on its own for a bug fix or another concrete change. Both behaviors hold unless you say otherwise: state a different starting branch, or "only open pull requests when I ask," in the task or the project instructions. Claude Projects are in public beta on Pro, Max, Ultra, Team, and Enterprise plans.